A team building a plugin marketplace finds that its Claude coding agent delivers patches without tests. The lead wants to change the instructions without creating a new agent, because the agent's ID is already stored in the application's configuration.

The update call in Claude Managed Agents (beta) does this. In the PHP SDK (1.0.0 or later), it takes the agent ID as the first positional argument, the agent's `version` as a named argument, and then the fields to change:

```php
$updatedAgent = $client->beta->agents->update(
    $agent->id,
    version: $agent->version,
    system: 'You are a helpful coding agent. Always write tests.',
);
echo "New version: {$updatedAgent->version}\n";
```

Because each version of an agent is immutable, changing `system` produces a new version. The lead reads that number from `$updatedAgent->version` on the returned object and uses it when starting sessions that should follow the revised instructions.